Before a Go type switch can tell what kind of value arrived on a Claude stream, it needs access to the value's concrete type. Printing text asks that question twice: is the event an `anthropic.ContentBlockDeltaEvent`, and is its `Delta` an `anthropic.TextDelta`? When both match, the text chunk is in the delta's `Text` field.

```go
for stream.Next() {
    event := stream.Current()
    switch ev := event.AsAny().(type) {
    case anthropic.ContentBlockDeltaEvent:
        switch d := ev.Delta.AsAny().(type) {
        case anthropic.TextDelta:
            fmt.Print(d.Text)
        }
    }
}
```

The Claude API Go SDK method that makes both switches possible is `AsAny()`.